# How to import your Claude for Government Web data into Claude Desktop

These steps copy your conversations and projects from Claude for Government Web (the web app) into Claude Desktop connected to Claude for Government. You start the import yourself, at a time you choose.

**Prepare the computer.** Update Claude Desktop to version 4.29.0 or later and restart it, or ask your IT administrator to do the update. Plan for 10 GB of free disk space.

1. In Claude Desktop, open **Settings**, go to the **Import & export** page, and click **Import…**.
2. Click **Sign in to Claude for Government Web…**. A dialog opens; click **Sign in** there.
3. Claude Desktop displays a one-time code and opens a tab in your default browser. The code expires after a few minutes.
4. In the browser tab, type the code and approve the request. Use your work account if you are asked to sign in. Then return to Claude Desktop.
5. Look at the email address the dialog shows and make sure it is your work address.
6. Click **Fetch export** and wait until the download finishes.
7. Click **Continue** and review what will be added.
8. Click **Import**. This step can take a few minutes.
9. Read the dialog's report of what it brought over, then click **Done**.

Your imported conversations now appear in the Claude Desktop sidebar. Your imported projects appear under **Projects**.